**Which part of a request changed since the last turn?**

Four things are checked when the Claude API explains why a request missed the prompt cache: the model, system prompt, tools, and messages. The API shows whether any of these changed from the previous turn. That answer comes from cache diagnostics, which Anthropic introduced in public beta on May 13, 2026, and it is reported under this name:

```text
cache_miss_reason
```